`output_tokens_per_minute` does not appear in this `limits[]` list, taken from Anthropic's sample default response of the Claude Rate Limits API workspace endpoint:

```json
[
  {
    "type": "requests_per_minute",
    "value": 1000,
    "org_limit": 4000,
    "source": { "type": "workspace" }
  },
  {
    "type": "input_tokens_per_minute",
    "value": 500000,
    "org_limit": 10000000,
    "source": { "type": "workspace" }
  }
]
```

The default response shows overrides only, so a limiter type missing from a listed group has no workspace override. The workspace inherits the organization's value for it. This group overrides requests and input tokens, and takes its output token limit from the organization.